A game studio wants an agent to run build scripts on the studio's own build machines. A second agent, which drafts patch notes, has no reason to touch that hardware.

In Claude Managed Agents, the environment's `config.type` decides where an agent's tools, such as bash commands, file operations and code, execute. It takes one of two values.

`"cloud"` runs the session's container on Anthropic's infrastructure. That suits the patch-notes agent, because the studio supplies no machines for it.

`"self_hosted"` moves tool execution to the developer's own infrastructure, which fits the build agent. The relevant fragment of its environment is:

```json
{"config": {"type": "self_hosted"}}
```

The setting concerns tool execution. The agent loop itself runs on Anthropic's orchestration layer.